**If I turn on "Always allow" for connector tools on Enterprise, does it override what our custom roles grant?**

It doesn't override them. On Claude Enterprise plans where Chat and Cowork are separate options, **Allow "Always allow" for connector tools** operates alongside custom role grants, and whichever layer is most restrictive wins. The setting, located in **Organization settings > Capabilities** and off by default, determines whether Cowork members can skip per-task approval for connector tools that can make changes. So switching it on can't loosen a tighter custom role grant, and a more generous role grant can't get around the setting while it's off. The Claude support article "Manage custom roles on Enterprise plans" explains how the layers combine.